Free-tier users of a debugging assistant can ask it to chase a flaky test, and now and then a run keeps going far past what a free account is worth. The developer's fix is a timer that kills the run, which tracks minutes rather than money.

Claude Managed Agents (beta) has a hard dollar budget per session. Set `budget` when creating the session with `POST /v1/sessions`. The amount is given in cents, so "500" means $5; writing "5" would allow only five cents.

Once spending hits the cap, the session pauses with `budget_reached`. Changing the budget or removing it resumes the session. That maps neatly onto the product: when a free user's session pauses, the app can offer an upgrade, raise the budget for those who accept, and let the same session carry on.